A crop-advisory assistant renews each farm cooperative's Claude token from a job that runs every half hour, and now and then a token expires between runs.

The job calls `refresh_connection(connection_id)` from Anthropic's Python refresh sample for Linked billing (Claude Platform OAuth, in beta). That function contacts `auth.claude.com` only when the access token has 600 seconds or less left. Otherwise it returns the stored token and its expiry:

```python
REFRESH_MARGIN_SECONDS = 600

if not force and tokens.expires_at - time.time() > REFRESH_MARGIN_SECONDS:
    return tokens.access_token, tokens.expires_at
```

A 30-minute interval can skip that margin entirely. Schedule the call more often than every 10 minutes for each customer so that a run always lands inside it.

To renew a token that isn't near expiry, call `refresh_connection(connection_id, force=True)`; the argument is keyword-only. It doesn't override a hold: a connection whose refresh token might already have been used still raises `RefreshOnHoldError`.